# Onboarding letter: what to read first in a prompt caching ticket

You will soon get tickets saying that our Claude API cache hits are too low. The temptation is to move `cache_control` markers, the breakpoints that tell the API how much of the prompt to cache. Please look at the structure of the requests before that. The cache key comes from the exact bytes of the prompt, rendered as `tools`, then `system`, then `messages`, and three structural choices outweigh marker placement.

Start with the system prompt, which should be frozen. Text such as "current date: X", "mode: Y" or "user name: Z" sits near the front of the prefix, and when it changes, everything behind it is invalidated. Such values belong in `messages`. Use a `{"role": "system", ...}` message on models and platforms that support one (Claude Opus 5.5 is a supported model, Claude Sonnet 5 is not), and text in a user message elsewhere.

Next, compare `tools` and `model` across consecutive requests of one conversation. Tool definitions occupy position 0, so one added, dropped or reordered tool costs the entire cache. Caches are scoped to a model, so routing a turn to another model has the same effect.

Last, find every helper that makes its own API call: the summarizer, the compaction step, the sub-agents. Each should take `system`, `tools` and `model` from the parent request unchanged and add its own content at the end. In Python:

```python
fork = {
    "model": parent["model"],
    "system": parent["system"],
    "tools": parent["tools"],
    "messages": parent["messages"] + [{"role": "user", "content": "Summarize the work so far."}],
}
```

A helper that reconstructs any of those three fields differently reads nothing from the parent's cache. Review the breakpoints once these three checks pass.